For work that involves connecting to BigQuery, querying its datasets, and drawing insights out of the data stored there, the Claude plugin marketplace carries an entry from Google LLC. The plugin is called BigQuery Data Analytics. According to its marketplace listing, it covers those three tasks for BigQuery datasets and data, and its page can be found at claude.com/marketplace/plugins/bigquery-data-analytics, where Google LLC is credited under "Made by."